**Q: Before we migrate: we've had zero data retention for ages, now labelled "Legacy ZDR". Will a Claude model with a data retention requirement just work there?**

Only with authorization. Anthropic must have authorized your organization to use that particular model under Legacy ZDR (Zero Data Retention). If it hasn't, requests to the model from that workspace fail, so confirm this ahead of the migration.

Without the authorization, you have two other places to send the requests. One is a workspace that uses Enterprise Frontier Safeguards (EFS), the beta ZDR offering for eligible organizations in which Sealed Safety Data goes to storage you own. The other is a workspace on Anthropic-managed storage. If you choose that second option, be aware that Anthropic stores encrypted copies of your prompts and responses there.